Streamed replies need specific handling at a model gateway, meaning a service you run that receives model calls from a self-hosted Claude Managed Agents server. The gateway has to pass each streamed reply on as it arrives. If it doesn't, long replies can fail. Put this behavior in place before you restart your servers to apply the gateway settings.